A Claude Code cloud task begins with picking the code to work on, and a single session can span more than one repository if you add several. At claude.ai/code or in the Claude mobile app's Code tab, that choice is made below the input box, in the repository selector. The layout at claude.ai/code with a centered input box routes it differently: the first control under the box is a folder menu, and the list is in its **Repositories** submenu.